A developer building a Mac app for a fitness studio has two kinds of users: instructors who lead a Zoom class and members who attend. He searches the Zoom invite for a setting that tells them apart and finds none. The macOS Meeting SDK reference in the Zoom plugin, in Anthropic's knowledge-work-plugins repository, explains why. The setting is `ZOOM_ROLE`, a required variable that gives the signature role, and its value comes from the app's business logic. His own code has to decide it.

The reference lists two values: `0` for an attendee and `1` for a host. So the studio app uses `0` for a member and `1` for an instructor. When the host starts the meeting, the reference also calls for `ZOOM_ZAK`, the host authorization token.